# Decision guide: slow, silent or proxied SSH hosts in Claude Desktop

Use this guide when Claude Desktop can't open an SSH connection from your computer to a remote machine. The messages with that meaning include `Host did not respond`, `Host unreachable`, `Host name not found`, `Connection refused`, `Connection timed out`, `Network error`, `SSH handshake failed` and `Host closed the connection`.

**Is the machine slow, or reached indirectly?** A machine that needs more than 30 seconds to respond, or one that you reach through a jump host (an intermediate machine) or a `ProxyCommand`, is a timeout or jump host case. For anything else, or if the message persists, try the connection with `ssh` in a terminal.

**Does the message name a proxy or jump host?** For `Proxy or jump host didn’t connect` or `Check the proxy or jump host for <host>`, select **View details** and read the output of the jump host or the `ProxyCommand`. Move to a terminal test when that output doesn't reveal the cause.

**Did the connection time out?** After a message such as `Connecting to <host> timed out`, raise `ConnectTimeout` in your computer's `~/.ssh/config`.

| Situation | `ConnectTimeout` value |
| - | - |
| Jump host or `ProxyCommand` | More than 90 seconds, plus any time that the jump host waits for you |
| Machine takes over 30 seconds to respond | More than its response time, since Desktop's `ssh` timeout defaults to 30 seconds |

**Which machine asks for a phone approval?** When the jump host waits for it, add the waiting time to `ConnectTimeout`. When the remote machine itself waits at login, the limit is 75 seconds, and no `ConnectTimeout` value extends it.